**PeakVI troubleshooting: poor clustering and batch dominance**

In Anthropic's bio-research plugin, the scvi-tools skill's PeakVI reference has a troubleshooting table that includes poor clustering and batch dominance in scATAC-seq analysis. According to the table, poor clustering is caused by too few informative peaks and is addressed by using variable peaks. When batch dominates, the table blames strong technical effects and advises ensuring that `batch_key`, the batch annotation column passed during setup, is set.

```python
scvi.model.PEAKVI.setup_anndata(adata, batch_key=batch_key)
```